**Q: Backend dev here, asked to build the relay for our iOS team's Claude app. They use Apple's Foundation Models framework. What kind of traffic will I see, and what should I read?**

Read up on the Messages API in the Claude API reference. The Messages API is what sits underneath Claude for Foundation Models, the beta Swift package your iOS colleagues are using. When their app is configured with `.proxied` authentication, your relay receives standard Messages API requests. It attaches a Workload Identity Federation access token or a Developer API key as `Authorization: Bearer <credential>` and forwards each request to `https://api.anthropic.com`. The package uses only those Messages API capabilities that Apple's provider protocol can express.